Priya runs IT automation at a logistics company on Claude Enterprise. Her nightly script approves the connectors that staff asked for, but its log shows only "400", so she cannot tell one failure from another.

The script calls the Admin API's Approve Connector Request endpoint, `POST /v1/organizations/connector_requests/{directory_connector_id}/approve`, part of the beta Connectors API. Several different failures share status 400. The specific code is the value of `error.details.error_code` in the response body, for example `connector_requires_setup` or `connector_unavailable`, so the script should log and branch on that field.

The endpoint can also return the general HTTP errors, which need their own fallback branch. A request without the header `anthropic-beta: ce-connectors-2026-09-16` returns `404`. The API serves Claude Enterprise organizations only, not Claude Platform (Claude Console) organizations or those with HIPAA readiness enabled.